A backend engineer at a freight company has inherited a dispatch assistant made of a coordinator and several specialist agents. She has decided to try collapsing it into one agent, and she wants to know whether she has to build all the testing and tuning tools herself.

Anthropic's article "Building agents: When to fold subagents into your main agent loop," written by Diane Sarkis and dated October 22, 2026, said Anthropic had recently released a set of Claude API skills that can help with most of that migration work. It listed four:

- `/claude-api build-eval`, for creating evals
- `/claude-api prompt-audit`, for flagging instructions written for older models
- `/claude-api hillclimb`, for iterative improvement against an existing eval
- `/claude-api cost-optimize`, for proposing savings one change at a time

The article's claim was that these skills help with most of the work, not all of it.